`sandbox.network.strictAllowlist` is a Claude Code setting that was added in version 2.1.219 on July 24, 2026. It governs the network access of sandboxed commands, meaning commands that run inside the Claude Code sandbox. With the setting in effect, a host that is not on the allowlist was denied outright, and Claude Code showed no prompt about it.